At a bakery chain, Claude can call a tool that places flour and butter orders. The chain's approval service sees what managers type, yet an oversized order went through because nothing looked at the action that Claude chose afterward.

Inference hooks, a feature for Claude Enterprise organizations only, cover this with a second event. The organization needs **Validate tool calls** turned on. Whenever a model response then contains tool calls, Anthropic sends a tool call frame to the AI security server, the HTTPS service that returns allow or deny verdicts, before any of those calls runs. The frame is marked by its top-level field `"type": "tool_call"`.

Anthropic waits until the server responds or the verdict timeout elapses. In an organization where **Validate tool calls** is off, the server does not get this frame, so the developer should confirm the setting before debugging the handler.